**Reading `invalid_request` in a PAR or token error body**

`invalid_request` is the `error` value that the pushed authorization request (PAR) and token endpoints of Claude Platform OAuth (beta) use for a required parameter that is absent or invalid. Examples include no `state`, no PKCE challenge, and a `user_profile_id` that doesn't identify an active user profile in your organization. These endpoints normally deliver errors as JSON with two fields:

```json
{
  "error": "invalid_request",
  "error_description": "..."
}
```